# Button clicks and dispatch in a Zoom Team Chat chatbot

Chatbot messages in Zoom Team Chat can contain buttons. When a user clicks one, Zoom sends the bot's server a webhook (an HTTP POST request) with the event `interactive_message_actions`. The Team Chat webhook guide in the Zoom plugin, which is partner-built and lives in Anthropic's knowledge-work-plugins repository, shows a payload with `accountId`, `toJid`, `messageId`, `userName` and `actionItem`, an object holding the button's `text` and `value`.

Code should branch on `actionItem.value`, the value the developer defined for that button. The guide's handler replies to two known values, logs anything else, and returns status 200 in every case:

```javascript
async function handleButtonClick(payload, res) {
  const { actionItem, toJid, accountId, userName } = payload;
  console.log(`${userName} clicked: ${actionItem.value}`);

  switch (actionItem.value) {
    case 'approve':
      await sendChatbotMessage(toJid, accountId, {
        body: [{ type: 'message', text: '✅ Approved!' }]
      });
      break;
    case 'reject':
      await sendChatbotMessage(toJid, accountId, {
        body: [{ type: 'message', text: '❌ Rejected' }]
      });
      break;
    default:
      console.log('Unknown action:', actionItem.value);
  }

  return res.status(200).json({ success: true });
}
```

The reply call has the same shape in the guide's handler for `bot_notification`, the event for user messages. There the user's input, `cmd`, goes to a processing function such as an LLM call, and the result is sent with `sendChatbotMessage(toJid, accountId, { body: [{ type: 'message', text: response }] })` before the handler returns 200 with `{ success: true }`.

A `default` case also matters one level up, in the `switch` that chooses a handler by event name. The guide recommends that it log the unsupported event and still answer 200 with `{ success: true }`, and it warns that omitting the case makes the handler crash on new events.